**I'm new to this and about to add a service account to a workspace. Does the role I pick actually matter, or is it just a label in the member list?**

It matters in two ways. In the Claude API, the `workspace_role` you assign decides what the service account is able to do inside that workspace. It also governs which workspace-scoped permissions the service account can be granted when it authenticates through federation.

You set the role in the body of the beta endpoint `POST /v1/organizations/workspaces/{workspace_id}/service_accounts`, choosing among `"workspace_admin"`, `"workspace_developer"`, `"workspace_restricted_developer"` and `"workspace_user"`. If the account signs in through workload identity federation, pick the role with those workspace-scoped permissions in mind. The call requires an OAuth access token with the `org:admin` scope and rejects Admin API keys.